A newsletter publisher runs a content-drafting agent on Claude Managed Agents. The agent was flagged and paused, and the administrator resumed it. Some time later it's paused again, though nobody on the team clicked **Pause agent**.

The setting to look at is automatic pause, part of risk detection in Managed Agents. With automatic pause on, the next check can pause a resumed agent again.

The intended order is to pause, apply the fix, update existing sessions, and only then click **Resume** and confirm with **Resume agent**. The administrator should verify that the middle steps were finished, because existing sessions keep the tools that they started with. A pause stops running sessions, blocks new ones and ends the sandboxes of all the agent's sessions.